**`type`, `url`, `headers`, and `oauth` for remote MCP servers in `.mcp.json`**

In the `.mcp.json` of a plugin in `org-plugins/`, the organization plugins directory of Claude Desktop on 3P, a remote MCP server sets `type`, not `transport`, to `http` or `sse`. The entry supports only `url`, `headers`, and `oauth`. The value of `url` has to be the server's final address, because Claude Desktop doesn't follow redirects to another address.

```json
{
  "mcpServers": {
    "internal-search": { "type": "http", "url": "https://mcp.example.corp", "oauth": true }
  }
}
```